**Q: I figured the Claude API would throttle heavy shell commands somehow. Is there a request parameter for memory or CPU on the bash tool?**

The limits are set on your side, because the shell is yours. With the bash tool (`bash_20250124`), Claude doesn't run anything itself. It returns a `tool_use` block naming a command, and your application executes that command in a bash process it owns. Put resource limits on that process for three things: CPU, memory and disk. `ulimit` is one way to set them. These caps are an addition to isolation, so the session should still run in a container or virtual machine as the least-privileged user able to do the work.